**How do I get bold white header text on a colored background in a PowerPoint table's XML?**

The Pitch Agent's PowerPoint XML Reference (pitch-deck skill, anthropics/financial-services) does it in two places. On the run properties, `<a:rPr>`, set `b="1"` for bold and nest an `<a:solidFill>` with `FFFFFF` for white text. The background is a separate `<a:solidFill>` inside the cell properties, `<a:tcPr>`.

```xml
<a:tc>
  <a:txBody>
    <a:bodyPr/>
    <a:lstStyle/>
    <a:p>
      <a:pPr algn="l"/>
      <a:r>
        <a:rPr lang="en-US" sz="1000" b="1">
          <a:solidFill>
            <a:srgbClr val="FFFFFF"/>
          </a:solidFill>
        </a:rPr>
        <a:t>Source</a:t>
      </a:r>
    </a:p>
  </a:txBody>
  <a:tcPr>
    <a:solidFill>
      <a:srgbClr val="E67E22"/>
    </a:solidFill>
  </a:tcPr>
</a:tc>
```

The orange `E67E22` is a placeholder for your template's brand color. Create the table with python-pptx first, and edit a backup copy.